Reference docs for Anthropic's analytics agents are written for retrieval by an LLM, according to the data team's June 3, 2026 article on self-service analytics with Claude. They describe tables by grain, scope and exclusions. They explain the mechanics of gotchas, for example "exclude known free-email domains, but keep custom ones like anthropic.com". They also carry explicit routing triggers, such as "IF the question is about experiment lift… DO NOT use for raw event counts". The team leaves out prescriptive recipes that go stale.